After a block on Claude Fable 5, Fable 5.1, or Fable 5.2, a user who has automatic model switching on may get the answer from a different Claude model. That answer carries its own separate charge, priced at the rates of the model that took over. The re-run comes with a cache miss, and Anthropic offsets it with a credit applied when the request is made. These are the billing terms for fallback requests.